**Q: No `anthropic-thinking-prefix-mismatch` header on any of our Claude responses. So no history breaks?**

That conclusion doesn't follow. A missing header means "no diagnosis", not "no break". This unpublished header explains preserved-thinking failures, where a replayed thinking block no longer matches the conversation before it on models such as Claude Fable 5.2. It can be missed on streamed responses, and a partner cloud's proxy is not guaranteed to forward it.

Even when present, it may say little. The detail (kind, pattern and changed path) is given only for thinking blocks that your own organization created, and for other blocks it carries just the bare fact of the mismatch. Detect breaks by diffing consecutive requests, and confirm them with `input_transformations` under the beta header `thinking-binding-controls-2026-08-01`.